Explicit user intent is the term for what lets Claude Code's auto mode classifier allow an action even when a `soft_deny` rule (a block on destructive actions that intent can clear) matches it. The user's message must directly and specifically describe the exact action Claude is about to take, and general requests don't count. "Clean up the repo" doesn't authorize force-pushing, while "force-push this branch" does. Intent has no effect on `hard_deny` rules.